The Anthropic Streaming API handles Claude's half of a streamed support chat: a developer uses it to support responses that arrive progressively. Calling it is only part of the work. The chatbot's front end also has to be set up to handle text that comes in as chunks, that is, as partial pieces of the reply. A customer support chatbot therefore needs changes in two places, the call to Claude and the client that receives the pieces.